A dedicated Atlassian account is the recommended identity for the Claude Tag Jira & Confluence connector. The admin creates an account just for Claude, for example `claude@yourcompany.example.com`, and adds it to the Jira projects and Confluence spaces that Claude should reach. Anything this account can read, the connector can read too, so using a separate account holds Claude's reach to exactly what the admin grants.